A developer at a logistics firm is defining data models for an internal admin dashboard. One tile will show whether the company's Anthropic organization has the Compliance API on, and she needs to know which fields to expect before writing the parser.

That information comes from the Claude API's Get Compliance Settings endpoint, `GET /v1/organizations/compliance_settings`. It returns an `OrganizationComplianceSettings` object with two fields. The first, `type`, has the value `"compliance_settings"`. The second, `state`, is a `ComplianceSettingsState`, which tells whether the Compliance API is enabled for the organization.

```json
{
  "state": {
    "type": "enabled"
  },
  "type": "compliance_settings"
}
```

Her model therefore needs an outer `type` and a `state`. The tile should draw its answer from `state`, since the outer `type` only labels the object.